**What is the Windmill HR listing in the Claude marketplace?**

Windmill HR is a Claude marketplace listing, found at claude.com/marketplace/plugins/windmill-hr, that connects Claude to Windmill. With it you can draft performance reviews, manage 1:1 meetings, send pulses (Windmill's pulse surveys) and collect feedback in Windmill, all without leaving Claude. The listing's own tagline reads: "Draft performance reviews, manage 1:1s, send pulses, and collect feedback in Windmill, without ever leaving Claude." The page has an "Add to Claude" link for setting it up.